A self-taught programmer running a market stall has installed the SumUp plugin for Claude and is staring at an empty prompt, unsure what to type first.

Using the plugin starts with asking Claude to help build a SumUp integration. The plugin's marketplace listing suggests four prompts to try:

- "Integrate SumUp card payments into my Android POS app"
- "Add SumUp online checkout to my e-commerce site"
- "Set up SumUp Cloud API to control a Solo card reader remotely"
- "Add SumUp payment processing to my Node.js backend"

Each one says in a plain sentence what should be built and where. POS means point of sale. If the stall runs on an Android till app, the first prompt fits, while an online shop for the same goods would call for the second.